Sending a resized screenshot to Claude for a click involves matching the tool's declared display size to the image actually sent and putting the text instruction ahead of the image. Anthropic's computer and browser use best practices article (May 13, 2026) shows both in a `client.beta.messages.create` call using `model="claude-sonnet-4-6"` and the beta flag `betas=["computer-use-2025-11-24"]`. The tool, named `computer` and typed `computer_20251124`, takes the resized width and height:

```python
tools=[{
    "type": "computer_20251124",
    "name": "computer",
    "display_width_px": display_w,
    "display_height_px": display_h,
}]
```

The user message orders its content like this, with `b64` as the encoded PNG:

```python
"content": [
    {"type": "text", "text": "Click on the Submit button"},
    {"type": "image", "source": {"type": "base64", "media_type": "image/png", "data": b64}},
]
```